**Q: We have far more developers than the rows I get from the Claude apps gateway's effective spend limits call. Shouldn't it list everyone in the org?**

It can't. The Claude apps gateway isn't able to enumerate all organization members, so an unfiltered `GET /v1/organizations/spend_limits/effective` lists only principals (developer identities) with recorded spend. Someone who has no recorded spend is left out of that listing. To ask about particular people, name them with the repeatable `user_ids[]` filter, passing each person's OpenID Connect (OIDC) `sub`, the stable user ID from your identity provider:

```
GET /v1/organizations/spend_limits/effective?user_ids[]=robin-0001
```

A proxy or load balancer in front of the gateway captures `user_ids[]=` in its access logs. Check paging as well, since the default page size on this endpoint is 20.